The flags look right, yet Rafael suspects his subtitle-translation commands aren't going through Google at all. He passes his Google project and workspace on each `ant` command, on a laptop that has years of older Claude setup on it.

When the `ant` CLI calls Claude Models on Google Cloud (Anthropic managed), other credentials can take precedence over the Google Cloud settings: an API key, an authentication token, a configuration profile, or Anthropic's federation variables. Competing settings should be left unset before he runs a command.

To confirm the result, he runs `ant auth status` and checks that the `Google Cloud` row is marked `(active)`. Since he supplied the settings as flags, he has to pass the same flags to the status command:

```bash
ant auth status \
  --google-cloud-project YOUR_PROJECT_ID \
  --google-cloud-workspace-id YOUR_WORKSPACE_ID
```